`extract` is an optional field on a `mask` entry in Claude Code's `sandbox.credentials.envVars` setting. It holds a regular expression with at least one capturing group, and Claude Code masks only the text captured by group 1 of each match, leaving the rest of the value parseable. When neither `extract` nor `decode` is present, one sentinel (placeholder) replaces the entire value. The two fields can't be combined on the same environment variable entry.

```json
{ "name": "DATABASE_URL", "mode": "mask", "extract": "://[^:]+:([^@]+)@" }
```